**If `attested_at` equals my stored `created_at`, the attestation is active, correct?**

Not necessarily; check `state` too. In a Compliance API Security posture response, an attestation with `state` `review_due`, `check_passing`, or `setting_changed` is not in effect, even though its time equals the `created_at` of your newest stored `attested`, `changed`, or `renewed` activity.

The daily comparison gives this the verdict Expected, but it still carries an action. Act once on each new state, and do so without waiting for an Activity Feed activity to confirm it. For example, a control sitting in `review_due` for a week triggers one action. If its `state` goes back to `in_force` and later becomes `review_due` again, you act again, because the return to `in_force` resets the count.